An amateur astronomy club's Python script has an agent compile a monthly observing guide. The volunteer who maintains it has the finished session object and wants the guide saved to disk, but cannot tell which client calls to make.

For a Claude Managed Agents session (beta), the agent's deliverables are fetched through the Files API. In the Python SDK the listing goes through the `beta` namespace and passes the header explicitly, because filtering by `scope_id` requires `managed-agents-2026-04-01` on that request. The download uses `client.files.download` with a file ID.

```python
files = client.beta.files.list(scope_id=session.id, betas=["managed-agents-2026-04-01"])
for file in files:
    print(file.id, file.filename)

if files.data:
    client.files.download(files.data[0].id).write_to_file("/tmp/output.txt")
```

This saves the first listed file, and the printed filenames help pick another. The `if` guards against an empty list, since files can appear a few seconds after the session goes idle.